Claude Duet is designed to identify itself to websites as an agent. As Anthropic described it in its safety post (updated December 10, 2026), requests sent by its web browser include a distinct User-Agent header, and Anthropic publishes the public IP addresses it browses from. These signals let sites recognize Claude Duet and decide how to treat it. Anthropic says it will keep refining how the agent identifies itself.